Two nearly identical parsing functions sit in the codebase of a music-licensing service, one for the early failure notice from its agent's bulk royalty-statement checks and one for the failure inside the closing report. A new teammate asks whether both are needed.

One is enough. The checks are dynamic workflow runs in Claude Managed Agents (beta), and both notices use the same fields. The `workflow_run.error` event has an `error` object with a `type` and a `message`. On `workflow_run.status_ended`, a failed run's `result` is `{"type": "error", "error": {"type": ..., "message": ...}}`, so `result.error` holds that same pair. Only the location differs: `workflow_run.status_ended` has no top-level `error` field.

A shared Python formatter for the parsed payloads:

```python
def describe(error):
    return f'{error["type"]}: {error["message"]}'

def on_error(event):
    return describe(event["error"])

def on_status_ended(event):
    if event["result"]["type"] == "error":
        return describe(event["result"]["error"])
```